**Q: Zoom OAuth: same URL for the user's consent page and for fetching tokens, right?**

No, Zoom splits them across two endpoints. The OAuth flows guide in the Zoom plugin, a partner-built Claude plugin in the anthropics/knowledge-work-plugins repository, lists them as a split to remember:

- Authorization URL: `https://zoom.us/oauth/authorize`
- Token URL: `https://zoom.us/oauth/token`

The authorization URL is where an app sends a user's browser in User OAuth so the user can click "Allow". The token URL is where the app's server POSTs a request to receive an access token, whether it is exchanging an authorization code or using Server-to-Server credentials.